Amara manages infrastructure for a company with workers on several continents, and she has to decide which one should handle each incoming Zoom stream. The Zoom plugin's RTMS webhooks reference, in Anthropic's knowledge-work-plugins repository, offers a tip for production: route webhooks to workers in the same region as the Zoom server. The region can be read from the RTMS server URL, which contains an airport or region code:

```javascript
const hostname = new URL(serverUrl).hostname;  // rtms-sjc1.zoom.us
const region = hostname.split('-')[1].replace(/[0-9]/g, '');
```

The first line isolates the hostname. The second splits it at the hyphen, takes the part after it, and strips the digits. The code that Amara is after in this example is `sjc`, meaning San Jose, California, and she would send that webhook to a worker in that region.